**Montgomery County Food Bank and Claude: measured outcomes (textbook passage)**

Montgomery County Food Bank supplies food across Montgomery County, Texas, with a staff of 46. Anthropic's customer case study on the organization reports several results from its use of Claude, and it calls fleet and operations costs the clearest measure so far.

The central figure concerns overtime. Biweekly overtime for drivers and warehouse associates dropped from 99 hours to 11. Scott Burns, the food bank's President and CEO, credited that drop in large part to the shift analysis Claude supported. Claude had analyzed routing and shift patterns, and the food bank responded by staggering start times so that overtime stopped landing on the same few drivers. The case study adds that lower operating costs let the food bank deliver more food while holding overhead near 4%.

Savings also reached partner agencies, the organizations through which the food bank distributes meals alongside its mobile distributions and pantries. The sourcing team used Claude in Excel with one agency to see what it bought, where and at what price, and compared those prices with the at-cost rates the food bank gets from retail partners. That agency, the first to buy its food through the food bank, now spends 40% less to serve the same neighbors.

Internal reporting became faster too. Stephanie Arend, the Data Analytics Manager, used to need a week to assemble a monthly spreadsheet. With Claude Fable and Claude in Excel, the same spreadsheet takes 30 seconds, according to the case study.